A missing legal hold is treated as urgent whenever litigation is already active or reasonably anticipated. In that situation Claude is instructed to raise an urgent flag and to offer `/litigation-legal:legal-hold [slug] --issue`, where the slug is the matter's identifier. The offer is to run the command after the intake is finished. This instruction comes from the legal hold step of `/matter-intake`, a skill in the litigation-legal plugin of the anthropics/claude-for-legal repository.